**Twelve, eleven, nine, eight, five: Claude refusal lists by size**

One way to remember where Claude's classifier refusals apply is to rank the platforms by how many models each one names for the Messages API. A classifier refusal is the response returned when a safety classifier, a check that runs on requests and responses, declines a request.

*Twelve.* Claude Models on Google Cloud names Claude Fable 5.2, 5.1 and 5, Claude Mythos 5.2, 5.1 and 5, Claude Opus 5.6, 5.5 and 5, Claude Sonnet 5.6 and 5.5, and Claude Haiku 5.5. Choosing Anthropic managed or Google managed changes nothing: both cover the Messages API with the status Available. Microsoft Foundry (hosted on Anthropic) carries an identical set.

*Eleven.* Amazon Bedrock (bedrock-runtime) names those twelve except Claude Mythos 5, also as Available. Neither of the other two AWS platforms has a list this long.

*Nine.* Claude Platform on AWS names the twelve without any Claude Mythos model.

*Eight.* Amazon Bedrock overlaps with Amazon Bedrock (bedrock-runtime) on seven models: Claude Fable 5.1, Claude Fable 5, Claude Mythos 5.1, Claude Opus 5.5, Claude Opus 5, Claude Sonnet 5.5 and Claude Haiku 5.5. Its eighth and only other entry is Claude Mythos 5, so this list is not a subset of the eleven.

*Five.* Microsoft Foundry (hosted on Azure) has the fewest models of any platform, again with the status Available: Claude Opus 5.5, Claude Opus 5, Claude Sonnet 5.6, Claude Sonnet 5.5 and Claude Haiku 5.5. Claude Sonnet 5.6 is among these five although Amazon Bedrock's eight leave it out.